A parcel-tracking agent was written the stateless way: after Claude asks for a lookup, the code appends Claude's reply, appends the lookup result, and sends both. After moving to server-held conversations, that same step returns an error.

Message threads (beta, Messages API, header `message-threads-2026-08-12`) already hold Claude's reply, and a request must never include a message the thread has. A continue request that starts with the previous response returns an error. The new messages usually begin with a `user` message: either the person's next turn, or the `tool_result` blocks that answer the previous response's `tool_use`.

The agent should send just the `user` message with the lookup's `tool_result`, along with:

```json
"thread": {"type": "continue", "previous_message_id": "<previous response id>"}
```

Claude's reply still goes into the agent's own copy of the conversation, for replaying it in a new create request.